# Design note: features for a long-running agent on the Claude API Java SDK

**Goal.** A Java agent makes many tool calls over a long session. The team is weighing context editing, task budgets and the memory tool, and needs to know which client path and classes each one involves.

**Endpoint split.** Context editing and task budgets are beta and are called through `client.beta().messages()`. The MCP connector is the third feature on that path. The memory tool is non-beta, along with tool search, web search, strict tool use, programmatic tool calling, generated files, cache diagnostics, Agent Skills and user profiles.

**Context editing.** The configuration object is `BetaContextManagementConfig`, attached with `.contextManagement(BetaContextManagementConfig.builder()...)`. It holds an edit strategy, and there are two classes to pick from: `BetaClearToolUses20250919Edit`, named for clearing tool uses, and `BetaClearThinking20251015Edit`, named for clearing thinking. This agent chooses the first.

The trigger is a separate object. The order of construction is to build a `BetaInputTokensTrigger`, pass it to the edit's builder, and place the edit in the configuration. Writing `.inputTokensTrigger(N)` directly on the edit builder will not work, because no such shortcut is defined there.

**Task budget.** The budget is part of the output configuration, with `BetaTokenTaskBudget` nested in `BetaOutputConfig`:

```java
.outputConfig(BetaOutputConfig.builder().taskBudget(BetaTokenTaskBudget.builder()...))
```

**Memory tool.** On a non-beta request, one line adds it, using the class in `com.anthropic.models.messages`:

```java
.addTool(MemoryTool20250818.builder().build())
```

**Import rule.** `MessageCreateParams` exists in both `com.anthropic.models.messages` and `com.anthropic.models.beta.messages`. Code that sets context editing or a task budget imports the beta one.